**Surely the start rounds down and the end rounds up, so my whole window is always covered?**

Both ends round down, which can trim the tail of your window. The beta Usage and Cost Analytics API moves `starting_at` and `ending_at` back to a UTC bucket boundary, or to the hour when `time_bucket_width` isn't set.

Take `time_bucket_width=1h` with a range of `2026-09-01T10:43:00Z` to `2026-09-01T15:43:00Z`. The start is treated as `2026-09-01T10:00:00Z` and the end as `2026-09-01T15:00:00Z`, so the response covers 10:00 to 15:00 UTC. You gain 43 minutes at the front and lose 43 at the back. To include usage through 15:43, round the end up yourself and send `2026-09-01T16:00:00Z`.